A consultancy that built a bid-drafting tool under one Claude Platform organization is starting similar work under another, and an engineer proposes copying over the same Amazon S3 bucket name, encryption key and roles to save setup time. The plan runs into how customer-owned storage works in Enterprise Frontier Safeguards (EFS), which is in beta. From the moment a workspace has used a bucket, three things should be treated as tied to that organization: the bucket name, the KMS key and the IAM roles.

The trigger is use by a workspace, so plan on the tie even when retiring the bucket by detaching it and deleting its External Storage, Anthropic's record of the bucket, through the Admin API. In the resource inventory, the engineer can label those three items as belonging to the first organization and leave them out of the new project's setup.